**Q: I've been telling my team that an agent can't run something like `sleep 300 && ./check.sh` because commands starting with a long sleep get blocked. Is that still the case in the TypeScript Agent SDK?**

That advice is out of date from version 0.3.349 of the Claude Agent SDK for TypeScript. The release changed commands that start with a long `sleep` in two ways. They run instead of being blocked, and when they reach their timeout they move to the background instead of being stopped.

Keep the second part in mind for your example: if the command starts with a long `sleep` and hits its timeout, it carries on in the background.